**List User Activity: direction of change for chats, sessions, and artifacts**

List User Activity in the Claude Enterprise Analytics API reports on Chat and Cowork unified through the `chat` and `sessions` objects of `chat_cowork_unified_metrics`. The November 20, 2026 session rule could shift three counts there:

- `chat.distinct_conversation_count` could be higher, because a chat counted on each day that it got a message, including a message counted in `sessions`.
- `sessions.distinct_session_count` could be higher, or lower for some users.
- Artifact counts could move between `chat` and `sessions`.